# Code review: a scanner that strips tags before searching

This Python helper searches messages from the Compliance API's remote session messages endpoint (available to Claude Enterprise organizations). The author treated tagged text as boilerplate.

```python
import re

TAGGED = re.compile(r"<(system-note|session-context)[^>]*>.*?</\1[^>]*>", re.S)

def matches(message, term):
    for block in message["content"]:
        if block["type"] == "text":
            if term in TAGGED.sub("", block["text"]):
                return True
    return False
```

**What the tags are.** Both appear inside `text` blocks in Claude Tag and the new projects experience. `<session-context nonce="...">` wraps the session's instructions and context, for example a project's instructions and memory. It typically starts the first `user` message, sometimes fills that message entirely, and its closing tag carries the `nonce` attribute again. `<system-note>` wraps a note for Claude, such as handling guidance for the message or a change in the session.

**Blocking issue.** Anyone can type either tag into a message, so a tag doesn't establish authorship. With this regular expression, text that a person wraps in `<system-note>` is never searched. Scan the full block:

```python
def matches(message, term):
    return any(
        block["type"] == "text" and term in block["text"]
        for block in message["content"]
    )
```

**Second issue: the premise.** Stripping tags would not isolate what a person wrote anyway. In any remote session, Anthropic's servers can add text for Claude to a `user` message, the transcript leaves some of it out, and the rest isn't always marked.

**A note for later changes.** Don't add a "redacted" flag keyed on `<system-note></system-note>`. The transcript can omit some or all text between tags that Anthropic added, keeping the tags and setting no field, but an empty pair alone doesn't prove that anything was removed.